To create one of the redesigned Claude projects on a Team or Enterprise plan, a member selects New project after opening Projects in the sidebar of the web, desktop or mobile app. This works once an Owner has enabled projects for the organization. Owners do that under Organization settings > Projects, as the Project coordinator setting rolls out.